`/debrief` is a command in Unpaid Intern, a Claude marketplace plugin whose listing describes it as a free second brain for work. The command takes either a transcript or notes as its input. From that material, the listing says, it produces decisions, follow-ups, a meeting row and sources.